**Q: I never touched `/model` today, yet Claude Code gave me a slow turn that looked like a full cache miss. Can the model change without me picking one?**

Yes. Besides `/model`, these two Claude Code features switch models, and because each model has its own prompt cache, the request after such a switch starts with a fresh cache.

The first is `opusplan`, which can move between Opus and Sonnet when you toggle plan mode. Plan mode's instructions are only appended as conversation messages, so the miss comes from the model change itself. The second is automatic model fallback, which shifts your session onto a fallback model after a request is flagged. In both cases you get one slower, costlier turn before the new prefix is cached.